**Variable plus top-level directory name as a critical-path removal**

Claude Code's critical-path check, which guards protected directories from `rm` and `rmdir`, flags a target made of a shell variable followed by one common top-level directory name, such as `mnt`, `tmp`, `usr`, or `Users`. For example:

```bash
rm -rf "$TMPDIR/mnt"
```

The reason is the empty case: if `$TMPDIR` expands to nothing, the command removes `/mnt`, a direct child of the filesystem root.